Seven tools of the commerce-agents shopping agent on Anthropic's Managed Agents are executed by the host app itself instead of by the `storefront` MCP server. Six have names beginning with "present": `present_products`, `present_comparison`, `present_plan`, `present_guide`, `present_order_status` and `present_suggestions`. The seventh is `checkout`, which renders the cart for the host to complete and places no order. The repository calls this set of custom tools the presentation tools.